An IT lead at a regional hospital supplier has turned on the browser inside Claude Desktop. She wants Claude kept off the open web unless she has approved a site, but staff must still be able to look things up themselves.

On third-party (3P) deployments of Claude Desktop, the managed-configuration key `builtinBrowserDefaultDomainPolicy` does this. It is an enum, available since version 2.2553.0, that decides whether Claude may open sites in the built-in browser by default. The values are `allow` and `block`, and leaving it unset means `allow`.

```json
{ "builtinBrowserDefaultDomainPolicy": "block" }
```

The policy limits Claude only, so users can still view any site. Under `block`, the sites she lists in `builtinBrowserAllowedDomains` open even if the `allowedEgressHosts` key leaves them out.